When a teammate on a Claude Team or Enterprise plan loses a laptop, or there is reason to think their account has been compromised, their active sessions can be ended at once without taking away their membership. The beta feature for this is called "Sign out everywhere." One limit is worth planning for: nothing stops the member from signing in again right after. If the goal is lasting exclusion, pair the sign-out with removal from the organization or from your identity provider.